Priya runs a small catering business and has a pitch to a corporate client on Thursday. She already uses Claude to draft menus and emails, and she wonders whether she can get actual slides made there instead of opening a separate design program and starting from an empty file.

The Claude marketplace lists a plugin for this called Brightdeck, which also goes by the name A.I. Slides by Brightdeck. Its short description reads "Create presentations and slides, compatible with PowerPoint." The plugin lets a person create PowerPoint presentations right inside Claude, so Priya can build her pitch in the place where she already works.

To get it, she opens Brightdeck's page among the plugins in the Claude marketplace on claude.com and selects "Add to Claude," a link that opens in a new tab.